**Q: My Rust app uses the `anthropic` crate and I see zero log output, even when I suspect requests are being retried. How do I see what's happening?**

Silence is the default. The Anthropic Rust crate (public beta) logs through `tracing`, and nothing is printed until your program adds a `tracing` subscriber or a `log` logger.

After you install one, watch the `anthropic::http` target. Retries are logged there at the `info` level, which answers your question. At `debug`, the same target records each request and response together with its headers. The values of request headers are redacted, apart from a few safe ones. The `log` logger route depends on the crate's default `log` feature, which forwards events to the `log` crate when no `tracing` subscriber is installed.